**`ResultMessage.subtype` values**

The `subtype` field of `ResultMessage` is the primary way to check how a Claude Agent SDK loop ended, in both Python and TypeScript.

- `success`: the loop ended; `is_error` and `stop_reason` show whether Claude finished the task.
- `error_max_turns`: the `maxTurns` limit was hit first.
- `error_max_budget_usd`: the `maxBudgetUsd` limit was hit first.
- `error_during_execution`: an error, such as a cancelled request, interrupted the loop.
- `error_max_structured_output_retries`: no valid structured output came within the configured retry limit, either because every attempt failed validation or because a model fallback retracted the completed output with no successful retry.